**`billing:attribution`, `offline_access`, and a default workspace**

`billing:attribution`, `offline_access`, and a default workspace are the three things that the Claude Console looks for on your app when you turn off operator-only authentication, the Linked billing default that lets your operator service account bill customers without their tokens. The Console verifies nothing else. Two conditions are yours to confirm in advance: that your store holds a refresh token for every linked customer, and that your requests with those customers' access tokens work. Linked billing is part of Claude Platform OAuth, a Beta Service.